**How to set up a Zoom RTMS webhook endpoint**

This procedure follows the RTMS webhooks reference in the Zoom plugin for Claude (`partner-built/zoom-plugin` in Anthropic's knowledge-work-plugins repository). The webhook is the HTTP endpoint that Zoom calls when an RTMS stream starts or stops.

**Step 1: Pass the validation challenge.** When you configure the webhook URL, Zoom sends an event named `endpoint.url_validation`. Compute an HMAC-SHA256 of `payload.plainToken`, keyed with your secret token and encoded as hex. Return it as `encryptedToken`, next to the original `plainToken`. The plugin's example reads the secret from `process.env.ZOOM_SECRET_TOKEN`.

**Step 2: Acknowledge other events at once.** Send HTTP 200 before doing any work.

**Step 3: Process afterwards.** Hand the request body to asynchronous code only once the response has gone out.

```javascript
app.post('/webhook', (req, res) => {
  const { event, payload } = req.body;

  if (event === 'endpoint.url_validation') {
    const hash = crypto
      .createHmac('sha256', process.env.ZOOM_SECRET_TOKEN)
      .update(payload.plainToken)
      .digest('hex');

    return res.json({
      plainToken: payload.plainToken,
      encryptedToken: hash
    });
  }

  res.status(200).send();
  handleRTMSEvent(req.body);
});
```

The order of steps 2 and 3 matters. The plugin's reference calls slow webhook responses the #1 cause of random disconnects. A handler that takes too long leads Zoom to assume failure and retry. That retry creates a second connection, and since only 1 connection is allowed per stream, the first one is kicked out. A handler that runs `await heavyProcessing(req.body)` before replying is marked as wrong for this reason: Zoom may retry while it waits.